A single page carries everything that a user takes into a due diligence meeting. It begins with logistics (who, when, where, duration) and the three most important things to learn. Next come the questions, ranked by priority, sorted by topic and starred where they must be asked. Benchmarks, red flags and the items to request afterward complete the six parts. Claude produces this prep document as the final step of Anthropic's dd-meeting-prep skill for private equity.